Priya is building a chat panel for a travel agency's booking assistant with the TypeScript Agent SDK. Customers stare at an empty bubble until a whole reply lands, so she fakes a typing effect by revealing finished text letter by letter.

Real streaming replaces that trick. When the `includePartialMessages` option is true, `query()` yields `SDKPartialAssistantMessage` objects, the SDK's streaming partial messages. Each one has `type: "stream_event"`, and its `event` field holds a `BetaRawMessageStreamEvent`, a type that comes from the Anthropic SDK. Without the option, these messages are never emitted, so a handler waiting for them stays silent.

```typescript
import { query } from "@anthropic-ai/claude-agent-sdk";

for await (const message of query({
  prompt: "Suggest a weekend itinerary for Lisbon",
  options: { includePartialMessages: true },
})) {
  if (message.type === "stream_event") {
    console.log(message.event);
  }
}
```